**Site allowlist and blocklist controls for Claude Desktop's Browser pane**

The site allowlist and blocklist controls of the Claude in Chrome extension also govern the Browser pane, the tabbed browser in the Code tab of Claude Desktop. If an organization has already configured those lists for the extension, the Browser respects them automatically. One managed setting overrides the allowlist: `disableBrowserExternalNavigation` set to `true` blocks all external navigation in the Browser, allowlisted sites included.